**How results from background tasks, scheduled tasks and other sessions are labeled**

When a background task finishes, the TypeScript Agent SDK can inject a synthetic follow-up turn, and that turn yields its own result. Results also follow from a cloud scheduled task whose trigger fired and from a server-verified message sent by another of your sessions, and these two cases come with a `subkind`. All of them share one label on `SDKResultMessage`: `origin: { kind: "task-notification" }`.